A used-car marketplace wants its pricing agent to check recent recall news online and to call the company's own inventory tools. The developer was about to write a proxy that forwards these calls and decides who may make them.

For Claude Managed Agents on Amazon Bedrock, a beta offering, that job goes to Amazon Bedrock AgentCore Gateway. The gateway supplies agents with their MCP tools, and AWS's Web Search Tool is among them. This matters because the agent toolset's own web search and web fetch are not available on Amazon Bedrock.

Two things control access to the gateway's tools: the IAM role that the session runs as, and the gateway's own authorization. MCP servers on this platform are AgentCore Gateways, identified by ARN instead of by URL. AWS describes the Web Search Tool on its Add tools and skills page.